Take an Agent Skill for Claude whose `SKILL.md` crams finance, sales and product material into 800 lines. The remedy is to leave an overview in `SKILL.md` and move the detail into `reference/finance.md`, `reference/sales.md` and `reference/product.md`, with file references kept one level deep. Claude then reads only the file a request needs, an approach called progressive disclosure. The target for the trimmed main file is the token-budget guideline: a body under 500 lines, for optimal performance.